**We've been assuming MCP tool permissions in Claude Managed Agents are a binary choice, always allow or always ask. Are we missing anything?**

You are missing a third option. The `permission_policy` for MCP tool execution in the beta Claude Managed Agents API takes one of three types: `BetaManagedAgentsAlwaysAllowPolicy`, `BetaManagedAgentsAlwaysAskPolicy` or `BetaManagedAgentsAutoPolicy`. All three can appear on a tool's resolved configuration, `BetaManagedAgentsMCPToolConfig`. The same set is accepted in a per-tool override (`BetaManagedAgentsMCPToolConfigParams`) and in the defaults for a whole server (`BetaManagedAgentsMCPToolsetDefaultConfigParams`), where the field is optional and may also be null.